**My route key `wiki` never matches in the MCP tunnel proxy**

*I put `wiki` as a key under `routes`, assuming short names always work, and left `tunnel_domain` blank. Setup is MCP tunnels on Claude Platform, research preview. What's wrong?*

Short names work only when `tunnel_domain` is set. That field holds the base domain assigned to your tunnel. Once it has a value, the MCP tunnel proxy removes that suffix from the incoming hostname during route lookup, which leaves just the subdomain to compare with a key like `wiki`.

With `tunnel_domain` empty, nothing is stripped, and every key in `routes` has to be the exact full hostname. You have two fixes: fill in `tunnel_domain` and keep the bare subdomain key, or leave it empty and spell out the whole hostname as the key.